`CMA_MAIL__PASSWORD` is the environment variable that carries the SMTP password, `mail.password`, for a self-hosted Claude Managed Agents server. The password is environment-only, so it has no place in the settings file. On Docker Compose and Kubernetes, all the other email settings go in that file, including `mail.host`, `mail.port`, `mail.from`, `mail.recipients`, `mail.username` and `console.url`. A Docker Compose deployment adds the password to `.env` in single quotes:

```text
CMA_MAIL__PASSWORD='your-password'
```

A Kubernetes deployment adds it to the `cma-server-keys` Secret, or to the Secret named by `server.secretName` when that value is set.